Nadia has just joined a small insurance brokerage, where the shared inbox is split into "money", "claims" and "other". She wants a finer starting list of buckets before anyone automates the sorting.

The insurance support ticket classifier in the Claude Cookbook guide "Classification with Claude" (May 19, 2024) works with 10 categories that she can borrow. They are Billing Inquiries, Policy Administration, Claims Assistance, Coverage Explanations, Quotes and Proposals, Account Management, Billing Disputes, Claims Disputes, Policy Comparisons, and General Inquiries. The list separates questions from complaints in two areas: Billing Inquiries stands apart from Billing Disputes, and Claims Assistance from Claims Disputes. General Inquiries takes whatever doesn't fit neatly elsewhere. The guide's problem definition and labels were synthetically generated by Claude 3 Opus, so Nadia should check the ten names against the mail that her office really receives.